On a self-hosted environment, `user.interrupt` is not always a no-op against an idle Claude Managed Agents (beta) session. When a worker claims a work item and fails it, for example because of a memory-store mount error, the session sits `idle`. Sending the interrupt then puts the work back in the queue, and the next worker claim retries it. This differs from a thread idle with `end_turn` or `budget_reached`, where the interrupt changes nothing.